The eval-audit-and-sweep skill in Anthropic's cwc-workshops repository tells Claude to choose a phase from what the user says. Phrases such as "is my eval any good" or "review my eval" call for Phase 1, the audit of the eval's reliability. Phrases such as "which model should I use" or "what's the cheapest config that still passes" call for Phase 2, the sweep over models and parameters.